**Inside a `@beta_tool` function I've been returning error dictionaries, since I thought raising would break the run. Necessary?**

It isn't: raise an exception such as `ValueError`. The tool runner in the Anthropic Python SDK (the beta `client.beta.messages.tool_runner()`, which runs the tool loop) wraps errors internally. The idiomatic function has type hints on its parameters, defaults for the optional ones, a docstring with a description plus an `Args:` entry for each parameter, and a `str` return value:

```python
@beta_tool
def create_calendar_event(
    title: str,
    start: str,
    end: str,
    attendees: list[str] | None = None,
) -> str:
    """Create a calendar event with attendees.

    Args:
        title: Event title.
        start: Start time in ISO 8601 format.
        end: End time in ISO 8601 format.
        attendees: Email addresses to invite.
    """
    if attendees and len(attendees) > 10:
        raise ValueError("Too many attendees (max 10)")
    return json.dumps({"event_id": "evt_123", "status": "created", "title": title})
```